**Was Pulpit AI built on Claude from day one?**

No. Pulpit AI, the tool that turns pastors' sermons into content, originally ran on a different large language model (LLM). Anthropic's case study does not name that model, but it says the model didn't fully meet the unique needs of faith-based content creation. Two shortcomings are described: the earlier model struggled to parse complex theological ideas, and it often produced content that sounded robotic. Pulpit AI's CTO, Andy Waters, then suggested trying Claude.